**Uninstalling the last constraining plugin in Claude Code**

A constraining plugin is a Claude Code plugin that declares a version range, such as `~2.1.0`, on another plugin it depends on. When a user uninstalls the last plugin that constrains a given dependency, no version range applies to that dependency anymore. It resumes tracking its marketplace entry on the next update. While any other installed plugin still declares a range on it, the constraint continues.